**`MAX_STRUCTURED_OUTPUT_RETRIES`**

Setting `MAX_STRUCTURED_OUTPUT_RETRIES` changes how many attempts a Claude Code dynamic workflow subagent gets to produce output that passes `schema` validation. The `schema` is the option on an `agent()` call that makes the subagent return JSON matching a shape. Without a change, the count is five. When the output still fails validation after those attempts, the `agent()` call fails, and its error includes the last validation failure.